On Monday morning, every budget analyst whom Omar moved onto a newly created access level in Claude for government reports that Claude refuses their requests. None of them has done enough work to hit a personal limit.

Omar, the organization owner, created a self-managed seat tier, meaning a bundle of allowed models and spend limits that his organization defined itself. Self-managed tiers draw from the credits in the billing account that the organization spends from. Requests from people on these tiers are refused while that account has no credits, and also when the organization has reached a spend cap. Omar should check both conditions: whether the billing account holds credits, and whether a spend cap has been reached. For future rollouts, he should confirm that the billing account has credits before anyone is placed on a self-managed tier.